**Lifting Claude Code's block on writes outside the working directories**

Refusal messages in Claude Code versions before v2.1.347 stopped at the words `remove that setting`, while later ones add "and restart Claude Code". Lifting the block on writes outside the session's working directories involves both actions. Go through each settings file that contains the setting, delete it from all of them, and restart afterward. The setting to look for is `permissions.blockWritesOutsideWorkingDirectories`.